**I assumed a thorough AI investigation at eSentire still takes a few hours per case. Am I wrong?**

Yes, the reported average is far shorter. Anthropic's eSentire case study gives 6 minutes as the average length of an agentic investigation on the Atlas platform, which runs Claude Opus 4.6. Hours is what the case study says a senior analyst would need to replicate the same structured workflow manually. For comparison it cites the global median attacker dwell time, meaning how long an intruder remains inside an environment, which is 11 days across the industry.